A team running a desktop automation agent on Amazon Bedrock might have it working on Claude Haiku 5.5 with the `computer_20251124` tool. Pointing the same request at Claude Sonnet 5.6 produces a 400 error, and the same happens to code built that way for Claude Sonnet 5.5. Claude Sonnet 5.6 refuses all computer use tool versions that came before its toolset. The one to adopt is `computer_toolset_20260801`.